# Three records, three jobs: the Activity Feed, the transparency log and AWS CloudTrail

An organization that wants to check Anthropic's access to its data on Claude Platform works with up to three records, and each answers a different question.

## Did a person view the data, and why?

The Compliance API Activity Feed answers this. Whenever someone at Anthropic views your data, Access Transparency adds an event of type `anthropic_access` to the feed, as long as the access lies inside the boundaries of what the feature covers. The reason codes explain why a given access took place.

Reading the feed takes credentials suited to your platform. In most cases you set up the Compliance API and create either a Compliance Access Key or an Admin API key that is able to read the Activity Feed. Claude Platform on AWS is the exception: requests there are signed with your AWS credentials, and no Compliance API key is used.

## Can the events be verified?

Reading an event and verifying it are separate steps. For the second, use the transparency log, with which you can verify the Access Transparency events themselves.

## What was recorded about my own bucket?

With customer-owned storage, part of Enterprise Frontier Safeguards, Anthropic's systems write Sealed Safety Data to your bucket and read it back for automated safety monitoring. On Claude Platform, Access Transparency currently produces no record for that data. For an Amazon S3 bucket, turn to AWS CloudTrail in your AWS account to see what it records about Anthropic's calls.